Support tickets keep landing on Rafael's desk because his team's Model Context Protocol (MCP) server, reached over HTTP, answers every access problem with the same status code. App developers cannot tell a missing login from a missing permission.

The MCP authorization specification (version 2026-07-28) says servers MUST return appropriate HTTP status codes for authorization errors, and it names three:

| Status | Name | When to return it |
| - | - | - |
| 401 | Unauthorized | Authorization is required, or the token is invalid |
| 403 | Forbidden | Scopes are invalid, or permissions are insufficient |
| 400 | Bad Request | The authorization request is malformed |

Scopes are the named permissions attached to an access token. Rafael splits his single error branch accordingly. A call with no token or an expired one gets 401, a token lacking the needed permission gets 403, and a badly formed authorization request gets 400.